Rate limits and spend limits on Claude Platform work the same way whether usage is paid with purchased credits or with the monthly API credits that come with a Claude Max, Ultra, or Team plan. Every request paid from the plan's credits counts toward the monthly spend cap of the linked Claude Console organization. The cap and the credits run on different calendars. The spend cap resets on the first of each calendar month, while the plan's credits refresh on its billing cycle, or monthly if the plan is annual.